A game developer built a small demo herself but knows that part of it is tied to another company's trademark. She wants to know what Anthropic's repository terms would expect her to disclose, and whether she could also pass along a friend's script.

Section 5 (Original Creation) of the claude-code-playground Individual Contributor License Agreement (CLA) v2.2 contains two representations. The first is that each contribution is the contributor's original creation; submissions on behalf of others, such as the friend's script, are handled under section 7 (Third-Party Work). The second is that submissions include complete details of any third-party license or other restriction associated with any part of the contribution, including related patents and trademarks, of which the contributor is personally aware. Since she knows about the trademark, its complete details belong in her submission.